In July 2024, an estate agent attached a 7MB file on claude.ai without trouble. When her nephew sent the same file through the script he had written for her office against the Claude API, it was over the limit.

The two surfaces had different caps. As of the evaluation recorded in the Claude Cookbook's retrieval augmented generation guide, published July 2, 2024, the file size limit was 5MB for uploads through the Claude API and 10MB for uploads on claude.ai. A 7MB file therefore fit within the claude.ai limit and exceeded the API limit.

Under those limits, the nephew could shrink the file to fit the 5MB cap before sending it through the API, or the agent could keep uploading it on claude.ai. Both figures describe the limits as they stood at that date.